When a feature branch holds several commits, a pull request description drawn only from the most recent commit would miss earlier work. One Claude Code slash command reads every commit on the branch instead, then produces a description containing a test plan checklist, Claude Code attribution and a summary limited to 1-3 bullet points. This is the behavior of `/commit-push-pr` in Anthropic's Commit Commands Plugin.